When Claude Code launches `gh` as a subprocess, the tool needs some signal to credit the resulting traffic to Claude Code. Release 2.1.120 (April 28, 2026) provided that signal through the process environment. From that version on, Claude Code passed subprocesses an environment variable that `gh` could use for this attribution, and the name of that variable was `AI_AGENT`.